Say a Rust tool has read a PDF report into memory and wants Claude to summarize it through the Claude API. No encoding code is needed on your side: Anthropic's Rust SDK (beta) turns the bytes into base64 for the request. All your program does is wrap those bytes in a document block, and the constructor for that is `DocumentBlockParam::from_pdf_bytes(bytes)`.